**Pausing a Python script until the server has copied the results**

A script that fetches an agent's results from a self-hosted Claude Managed Agents server should first pause until copying finishes, checking every 5 seconds for at most 5 minutes. The bound matters because a turn with unchanged outputs emits no sync event. That event, `session.files_synced`, is in preview and untyped in the Python SDK. Each check is a call to `client.beta.sessions.events.list`:

```python
client = Anthropic()
session_id = os.environ["SESSION_ID"]
betas = ["managed-agents-2026-04-01", "self-hosted-files-2026-12-09"]
event_types: list = ["user.tool_result", "session.files_synced"]

for _ in range(60):
    events = client.beta.sessions.events.list(
        session_id, types=event_types, order="desc", limit=1, betas=betas
    )
    if events.data and events.data[0].type == "session.files_synced":
        print("Files synced")
        break
    time.sleep(5)
```